An IT director at a hotel group reads an announcement about "client-side checks" ending and "server-side checks" taking over. Her staff use the desktop app with Microsoft Foundry, and she can't tell whether it concerns them.

It does concern them. Claude Desktop on 3P (Claude Desktop with a third-party inference provider) runs its sessions on Claude Code. In Auto mode, a safety check reviews Claude's actions and blocks those it judges risky. Sessions ask the model provider for that review, and Claude Code has a built-in safety check that reviews actions when the provider doesn't.

In the announcements, "client-side checks" means the built-in check and "server-side checks" means the provider's review. The built-in check ends on February 16, 2027, at 10 AM Pacific Time (18:00 UTC), for all organizations. Before then, her team should confirm that the provider reviews actions and update Claude Desktop to 19.9903.1 or later.